A prospect with six buildings asks a maintenance firm what a service plan would cost, and the firm's owner wonders whether Claude will put a figure in the reply.

The speed-to-lead skill in Anthropic's Small Business plugin tells Claude to give direction, not a number. A number emailed under the owner's name is a commitment the prospect will hold them to, and pricing depends on things the model cannot see: access, unit age, what the crew finds. The skill's gotchas file marks "around USD 1,400 a month" as bad and offers this instead:

```
Straight answer on pricing: it depends on unit age and access, but for a
portfolio that size it usually lands cheaper than per-building contracts.
```

When a draft does name a price, it carries a flag in the digest (the owner's summary of inquiries and drafts), so the owner sees it before approving.